**Q: I'm trying to work out which C# SDK version covers adding and removing tools partway through a conversation. Was it a single release?**

It was spread over two releases of the Anthropic C# SDK. Version 12.39.0 (2026-07-24) added tool addition/removal blocks and `tool_change` events. Version 12.40.0 (2026-08-07) then added the `mid-conversation-tool-changes-2026-07-01` beta. Use 12.40.0 or later to have both the block and event types and the beta value.

Version 12.39.0 also touched fallbacks in two ways: it expanded the client-side fallback credit token types, and it added a default option for server-side fallbacks.